One integration test keeps failing at a job-board company. The test submits a bulk run of résumé-tip articles to Claude, aborts it, and asserts that the returned status equals `"canceled"`. The abort call reports no error, yet the assertion never passes.

The expected string is wrong. With the Message Batches API (asynchronous processing of Messages API requests) in the Claude Go SDK, a successful `client.Messages.Batches.Cancel` call returns a batch object whose `ProcessingStatus` is `"canceling"`, not `"canceled"`. The test should expect that value.

```go
canceled, err := client.Messages.Batches.Cancel(ctx, batch.ID, anthropic.MessageBatchCancelParams{})
if err != nil {
    log.Fatal(err)
}
fmt.Println(canceled.ProcessingStatus) // "canceling"
```

A canceled outcome does exist at a different level. When results are read with `ResultsStreaming`, an individual request can come back as `anthropic.MessageBatchCanceledResult`.